**Two ways to begin a project**

If you know the stream of work you want Claude to run, open the **New project** dialog and name it. If a cloud session is already busy with that work, bring the session's work into a project instead. Both routes lead to a Claude Code project (public beta), and both apply in the browser at claude.ai/code and in the desktop app's Code tab. The Claude mobile app on iOS and Android is the third place where projects can be created and used.